**`pre_tool_use` and `post_tool_use` hooks in the Multi-Agent Research System demo**

The `pre_tool_use` and `post_tool_use` hooks intercept every tool call in the Multi-Agent Research System, the Python `research-agent` demo for the Claude Agent SDK in `anthropics/claude-agent-sdk-demos`. The first acts before a tool executes and the second acts after. The demo illustrates the wiring with this pattern:

```python
hooks = Hooks(
    pre_tool_use=[tracker.pre_tool_use_hook],
    post_tool_use=[tracker.post_tool_use_hook]
)
```

Each argument is a list, here holding one hook from the `tracker` object.